The chief executive of a small invoicing company is less worried about today's rivals than about a large platform her customers already use, which might one day offer invoicing itself. The competitive-brief skill in the product-management plugin from Anthropic's anthropics/knowledge-work-plugins repository has a category for this: adjacent competitors, defined as products that do not compete today but could.

The skill names three kinds. The first is companies with similar technology, customer base or distribution that could expand into the product's space. The second is larger platforms that could add the product's functionality as a feature, which describes her concern. The third is startups attacking a niche that could grow into the core market.

Adjacent competitors are one of four levels in the skill's competitive set, alongside direct competitors, indirect competitors and substitute solutions.